The events of a Managed Agents session can be read from Rust either as a page or as a stream, using beta methods of the Anthropic Rust SDK. A page, typed `Page<BetaManagedAgentsSessionEvent>`, comes from `GET /v1/sessions/{session_id}/events`, which `list` calls with `EventListParams`. A stream, typed `EventStream<BetaManagedAgentsStreamSessionEvents>`, comes from `GET /v1/sessions/{session_id}/events/stream`, which `stream` calls with `EventStreamParams`. Both methods belong to `client.beta().sessions().events()`.

```rust
// params is an EventStreamParams
// awaiting yields EventStream<BetaManagedAgentsStreamSessionEvents>
client.beta().sessions().events().stream(params).await
```